**Required reviews stated at the end of a protocol run**

FDA Pre-Submission, biostatistician review and IRB approval are still required once a generated protocol is complete, and the closing message says so in its disclaimers. That message also recaps the run: what the intervention is called, whether it is a device or drug, its indication, the protocol details, the steps completed, where the final markdown file is located and which waypoint (saved progress) files exist. It is the final summary of the clinical-trial-protocol skill, from Anthropic's anthropics/healthcare GitHub repository.